# Timeline: one session of `cold-call-prep`, from briefing to class

The `cold-call-prep` skill in the Law Student plugin of Anthropic's claude-for-legal repository prepares a student for a cold-call, the professor's in-class questioning on an assigned case. A session runs in this order.

**Before the drill.** If the student has not yet briefed the case, the skill tells Claude to offer to run `/law-student:case-brief` first. The stated reason is that a brief also serves as a tool for cold-call preparation.

**During the drill.** Reaching the correct result is not enough. When an answer is right but sloppy, Claude is told to press for the reasoning: "You got there, but explain — why does the court's reasoning support that?"

**At the end of the drill.** The student receives a written summary. Its "Before class tomorrow" section lists particular things to re-check, such as facts the student got wrong or a rule they couldn't state. Its "Questions likely to come up in class" section gives the top 3 questions that the professor is most likely to lead with.

**After the summary.** Two follow-ups are conditional. Where prep exposed a weakness in the subject as a whole rather than in the one case, the skill directs Claude to follow with `/law-student:socratic-drill [subject]`. Where the case's rule deserves memorizing, Claude is to offer to add it to the flashcard deck.

**In class.** The predicted questions may or may not be the ones asked. The skill states that it is not the professor: the actual cold-call can go anywhere, and in its words, "This skill predicts patterns; professors surprise."